**`invalid_scope` right after turning on a scope**

*Enabled Offline access on my Linked billing app, sent a pushed authorization request a minute later, got `invalid_scope`. Bug?*

Probably just timing. For apps in Claude Platform's Linked billing beta, `auth.claude.com` refuses a pushed authorization request with `invalid_scope` when it asks for a scope that the app doesn't have. It also refuses a request sent in the few minutes after you change the app's scopes, because the change hasn't reached it yet.

Wait a few minutes and send the request again. If the refusal persists, compare the scopes you're asking for with the app's **Permissions** tab in the Claude Console. Asking for `offline_access` requires **Offline access** to be on.